The standalone Claude Science app was given end dates in Anthropic's December 2, 2026 changelog entry. Existing users could keep using it where it was installed until December 16, 2026, or until January 8, 2027 on Enterprise plans. After that, they can use Claude Science once it is available to them in Claude.